**Q: QuickDesign charged 480cr for a 12s Seedance 2.0 R2V job at 1080p. Expected 252. CLI bug?**

According to the QuickDesign skill, it's a known bug in the BFF rather than in the CLI. The registry prices Seedance 2.0 Reference-to-Video as `per_second × duration`, for example 12s × 21cr/s = 252cr at 1080p. When the registry cache is cold, the current BFF runtime occasionally falls back to the legacy formula, `(duration/5) × 200`, which gives 480cr for that job. To confirm, read the job's actual `token_cost` and compare it with the registry figure:

```bash
quickdesign video status seedance <reqId>
quickdesign cost seedance-2.0-r2v -d 12 -r 1080p
```